**Claude Tag routines in a group DM**

Claude Tag lets you set up a routine, which is standing work that Claude runs on a schedule, inside a Slack group DM. A routine created there posts its output in that group DM only. It doesn't deliver results into a channel or any other conversation. Posting into a second location is possible only for jobs whose own channel is public, and then only into another public channel in the same workspace that Claude has been added to.